**Getting a true or false grade, with reasons, for each RAG answer**

Measuring whether a retrieval augmented generation (RAG) system answers correctly requires a verdict per question and a reason behind it. One way is to give a grading model two texts, the answer the system produced and a reference answer, and have it return written reasoning plus a boolean in XML:

```xml
<content>
<explanation>The generated answer is incorrect because ...</explanation>
<is_correct>false</is_correct>
</content>
```

That is the end-to-end evaluation of Anthropic's Claude Cookbook guide "Retrieval augmented generation", dated July 2, 2024. It calls the two texts the Generated Answer and the Correct Answer, and its recorded run used Claude 3.5 Sonnet as judge.